You can't keep an exclusion list while also inspecting only chosen roles in Inference hooks, the Claude Enterprise feature that gets allow or deny verdicts from an AI security server. Moving **Inspect** over to **Only selected roles** therefore begins with removing each excluded role. To drop role scoping and inspect all members again, there is one action that, once confirmed, deletes the exclusions and disables **Only selected roles**: switch off **Limit by role** in **Who is inspected**.